# Two kinds of exception in Claude's skill and plugin scanning

Skill and plugin security scanning on the Claude Enterprise plan looks for signs that a skill or plugin misuses its access, and keeps one that fails from being used. An organization can narrow this protection in two ways that work differently: by role and by version.

**By role.** Organizations that use custom roles choose which members' own uploads and edits get scanned. The control is a role capability named **Skill and plugin security scanning**, turned on for each role that should have scanning. A member with several roles is covered as soon as any one of them has it. A member whose roles all lack it is exempt, so what they upload or edit for themselves goes unscanned, both for them and for whoever they share it with.

**By version.** An allow overrides the result of a scan that has already run. Once a version is allowed, the scan's banner goes away and members who have access can use it. The exception attaches to that single version and not to the skill or plugin as a whole, so the following version is scanned again.

An allow can be withdrawn. On the skill or plugin's page in **Organization settings**, selecting **Revoke** and then **Remove allow** makes the scan's result apply once more, which means a version the scan blocked returns to being blocked. Revoking isn't a rollback: it won't restore an earlier version for members.